`/product-legal:cold-start-interview` is the first command to run in the Product Counsel Plugin from Anthropic's claude-for-legal repository. It connects to the company's launch tracker (Jira/Linear) and reads ten past launch reviews to learn what the company actually blocks and what it waves through. From that history it builds a risk calibration table, which every other skill in the plugin reads from.

```
/product-legal:cold-start-interview
```